**Q: Which tools is plugin-dev's create-plugin command allowed to use, and does it need an argument?**

Both answers are in the frontmatter, the settings block at the top of `plugins/plugin-dev/commands/create-plugin.md` in anthropics/claude-plugins-official:

```yaml
argument-hint: Optional plugin description
allowed-tools:
  [
    "Read",
    "Write",
    "Grep",
    "Glob",
    "Bash",
    "TodoWrite",
    "AskUserQuestion",
    "Skill",
    "Task",
  ]
```

The argument is optional. Any plugin description you type after `/plugin-dev:create-plugin` reaches the command body through `$ARGUMENTS`, on the line `**Initial request:** $ARGUMENTS`. The `allowed-tools` list names nine tools: Read, Write, Grep, Glob, Bash, TodoWrite, AskUserQuestion, Skill and Task.